Adding a table, a code block, or a checklist in Claude Docs starts with the slash key (/), which inserts blocks. Referring to a person, another doc, or a doc tab (one of a doc's tabs) starts with the at sign (@), which creates a mention. A date can be added either way, as a block through / or as a mention through @. For an emoji chosen by its name, the key is the colon (:).